# `it only works directly with the Anthropic API`

`it only works directly with the Anthropic API` and `it only works with the Anthropic API` are reasons Claude Code can show when Code Mode, its experimental feature for making tool calls from JavaScript, didn't start. The fix depends on how you connect. With a cloud provider and no gateway, update Claude Code to v2.1.331 or later. With a gateway, apply the fix for `it isn't offered yet through a gateway or proxy`: remove the gateway and connect directly, or turn off Code Mode if the gateway has to stay. Then start a new session.